Priya runs infrastructure for a small logistics company whose systems are spread over more than one cloud provider. Her team already uses Eon for backups, and she wonders whether Claude can help with that work instead of her clicking through each task by hand.

The Claude marketplace lists a plugin named Eon, at claude.com/marketplace/plugins/eon. The listing describes it as the "Eon MCP server", which "exposes the Eon AI agent tools and skills for multi-cloud backup, recovery, inventory, and onboarding." Those four areas match what Priya manages: protecting data, restoring it, knowing what resources exist, and bringing new cloud accounts onto the platform.

To get it, she opens the Eon listing and uses its "Add to Claude" link, which opens in a new tab.